**`StartRawRecording()` and `StartRawLiveStream()` come before subscribing**

`StartRawRecording()` and `StartRawLiveStream()` are the Zoom Windows Meeting SDK calls that begin raw recording and raw streaming, the two ways of accessing raw meeting data. When an application receives no frames, the Zoom plugin's raw video capture guide puts two related checks at the top of its list. One of these calls must have been made before subscribing to video, and the code should have waited about 500 ms after starting before it subscribed.